# Three Ways scANVI Predictions Go Wrong: A Comparison

scANVI can transfer cell type labels from an annotated reference atlas to an unannotated query dataset. The label transfer reference (`label_transfer.md`) in the scvi-tools skill of Anthropic's bio-research plugin describes three problems with the predicted labels, and it gives each a different cause and remedy.

**Uncertain labels.** In the first case, many predictions come back with low confidence. The file traces this to the query, which contains novel cell types. Its remedy works on the affected cells: a researcher annotates the low-confidence cells by hand.

**Incorrect labels.** In the second case, the predicted cell types are wrong. Here the file points to the choice of reference, which doesn't match the tissue of the query. The fix is to use a tissue-appropriate reference.

**Uniform labels.** In the third case, every query cell is given the same prediction. The stated cause is that the query is too different. The remedy has two parts, which are checking data quality and trying a different reference.

The remedies differ in what they ask the analyst to change. Manual annotation is the listed answer only for the low-confidence case, and a new reference is not part of that answer. Wrong predictions and identical predictions both lead to a change of reference, but only the wrong-prediction case specifies that the replacement should suit the tissue. A check of data quality appears only in the remedy for identical predictions.